**Input billing categories in Claude prompt caching**

Prompt caching on the Claude API sorts a request's input into three billed kinds. Cache writes, the tokens being stored, cost 25 percent more than base input tokens with the 5-minute TTL (time to live) and 2x base input tokens with the 1-hour TTL. Cache reads, the tokens retrieved from an existing entry, cost a fraction of the base input token price. That read multiplier is set per model, so no one figure applies to every Claude model. Content that is neither written nor read is charged as regular input tokens.